A founder running a voice-assistant startup on a tight budget wants human feedback on his synthetic speech but needs to see the cost before any money leaves his account.

The Woodstitch — Human TTS & Voice AI Evals plugin in the Claude marketplace splits this into two tools. `create_eval` creates a listening study and prices it, and that step carries no charge. `start_eval` is the step that spends money: it draws on account credit, up to the quote the user approved. So the founder's sequence is to create the study with `create_eval`, read the price, approve the quote if it suits him, and only then have `start_eval` run. Spending through `start_eval` is capped at the amount he approved. Both tools act on his Woodstitch account, and the study has paid human listeners judge his text-to-speech audio blind.